`stop_reason.type` is not a sufficient refusal check by itself in Claude Managed Agents, and neither is `stop_details.type`. Either field can be the only sign that a turn was refused. A test on one field misses the turns where just the other holds `refusal`. This Python comparison uses dictionaries for the two objects.

```python
# Can miss a refused turn
refused = (stop_reason or {}).get("type") == "refusal"

# Catches either sign
refused = any(
    (obj or {}).get("type") == "refusal"
    for obj in (stop_reason, stop_details)
)
```